**One helper for beta and non-beta requests in Python**

An agent loop may need a beta feature on some runs and not on others, for example context editing with `betas=["context-management-2025-06-27"]`. The Anthropic Python SDK routes the two cases through different methods, so a shared helper checks whether `betas` appears among its keyword arguments `kw`:

```python
create = client.beta.messages.create if "betas" in kw else client.messages.create
```

Calls that carry `betas` end up at `client.beta.messages.create`, and all others go to `client.messages.create`.